**Q: Skyline is an academic lab tool, so I assume its codebase is pretty small. Right?**

No. The codebase for Skyline, the MacCoss Lab's open source protein analysis software, contains 700,000+ lines of C#. The team is small, but Anthropic's article on the lab's use of Claude Code reports that it had maintained the code for 17 years and runs 200,000+ automated nightly tests. As developers joined and left the University of Washington lab, the codebase absorbed their contributions. By 2024 it carried the usual burdens of a long-lived project, and certain areas had grown untouchable as developers turned over.